**What do I actually get when I add oasis-b's Living World Kit Lite for RPG Maker to Claude?**

The plugin has three kinds of contents. First is Living World Lite, a component that runs on your own computer. Second is a skill named rpg-maker-project, which is meant for use when you work on an RPG Maker MV or MZ game. Third is a set of five slash commands:

```
/bug-hunt
/explain-map
/plugin-audit
/trace
/world-map
```

In that order, the commands find bugs, walk through a single map, check the project's plugin list, follow a switch, variable, item or quest through the game, and draw all the maps with their connections as a diagram.